**Q: Writing my first hook with the TypeScript Agent SDK. Do I have to fill in every field of the synchronous return object?**

No. `SyncHookJSONOutput`, the synchronous return type for hooks in the TypeScript Agent SDK, marks all eight top-level fields as optional:

- `continue` and `suppressOutput` are booleans.
- `stopReason`, `systemMessage`, `terminalSequence` and `reason` are strings.
- `decision` is `"approve"` or `"block"`.
- `hookSpecificOutput` is an object for event-specific results.

One requirement appears when you include `hookSpecificOutput`. That object is a union, and each member needs `hookEventName`, which names the hook event and decides which other fields are allowed beside it:

```typescript
return {
  hookSpecificOutput: {
    hookEventName: "Setup",
    additionalContext: "Dependencies are installed.",
  },
};
```